**Q: Win rate and weighted pipeline: how does the report-builder sample define them?**

The definitions appear in "Monthly pipeline conversion", a sample report spec (saved report definition) from the report-builder skill in Anthropic's Small Business plugin. It is a cross-source spec, drawing on both HubSpot and QuickBooks, and these two metrics come from HubSpot:

```
Win rate          =  deals won / deals resolved             [HubSpot]
Weighted pipeline =  sum of (deal value x stage probability) [HubSpot]
```

Win rate divides deals won by deals resolved, where deals won is the count of deals closed-won in the period. Weighted pipeline multiplies each deal's value by its stage probability and adds up the results. The sample runs monthly, covers the prior calendar month and groups by deal stage.